The sample MCP server in the quickstart for MCP tunnels, a Claude Platform research preview, gets its dependency when the container starts. On a `python:3.13-slim` image, with the Python script `hello_server.py` mounted read-only under `/app`, the container executes:

```yaml
command: sh -c "pip install --quiet mcp && python hello_server.py"
restart: unless-stopped
```

That restart setting appears on all three services in the compose file, including the proxy (`mcp-proxy`) and `cloudflared`. The service holding the sample server is called `hello-mcp`.